**Who chooses what an agent may reach?**

A security manager at a publishing house hopes the tooling will look at a new research agent and tell him which sites it ought to be permitted. He would rather not make that call himself.

The openshell-policy design in anthropics/claude-quickstarts, which runs Claude Managed Agents tools in NVIDIA OpenShell sandboxes, leaves that call with him. It does not try to decide what an agent should be allowed to do in the first place. That decision is the ceiling, and it stays a human decision.

The ceiling is one file per kind of agent that states the most network access any of its sessions may ever hold. A person writes it and signs it, and the design accepts none that is unsigned or changed since signing. The automated parts prove that each sandbox's policy fits inside it.